A wall display in the IT office of a ferry operator should show everything about Claude access at a glance: headcount, open invitations, teams, who is on each, and what the custom access levels allow. It must never change anything. The developer's first key, scoped to `read:members`, doesn't cover the team data.

For a Claude Enterprise (claude.ai) organization, the Admin API has a scope suited to this display. An Enterprise Admin API key with the read-only `read:org_audit` scope can call every user management `GET` endpoint: members, invites, groups, group members and custom roles.

The narrower scopes explain the gap he hit. `read:members` covers member and invite `GET` endpoints, and the custom-role endpoints accept it too. Group `GET` endpoints need `read:rbac_groups` instead. A panel showing only people and invitations could stay on `read:members`, while the whole display can run on `read:org_audit` alone.